**Thresholds for finding cheap stocks**

Free cash flow yield over 5% and price/book under 1.5x are two fixed thresholds in one of Anthropic's stock screens. Three further tests are relative: P/E (price to earnings) should sit beneath the sector median, EV/EBITDA (enterprise value to EBITDA) beneath its historical average, and dividend yield higher than the market average. A last test asks whether insiders have bought within the past 90 days. Together these six checks form the value screen of the idea-generation skill in anthropics/financial-services.